**Can a connector write to plant systems on its own?**

In Anthropic's Claude for Manufacturing plugin it cannot. Changing data in a connected system takes three things in order: a proposal, a named scope, and explicit approval. Until those happen, the connection only reads. One might argue that a connector is plumbing and should be exempt from the draft-and-approve rule that governs consequential actions elsewhere in the plugin, but that exemption is ruled out. The rule is set in Step 8 and the approval gates of the `custom-connector` skill.